A junior developer at a recruiting agency has a tool that returns contacts as JSON text. He needs the small panel in the chat to receive that list and draw it, and he is unsure what order the startup code should follow.

The `build-mcp-app` skill from the `mcp-server-dev` plugin gives the order for an MCP app widget, the interactive page a host renders in an iframe. Create the `App` instance, set handlers such as `app.ontoolresult` before connecting, and only then call `await app.connect()`. In the skill's example the handler receives `{ content }` and parses the first item's text, which holds the tool's JSON.

```js
const { App } = globalThis.ExtApps;
const app = new App({ name: "ContactPicker", version: "1.0.0" }, {});

// Set handlers BEFORE connecting
app.ontoolresult = ({ content }) => {
  const contacts = JSON.parse(content[0].text);
  render(contacts);
};

await app.connect();
```